Advance notice of an upgrade is something a Keycloak administrator should arrange with the operator of a self-hosted Claude Managed Agents deployment. Keycloak matches the deployment's workload authorization grants against the users' identity provider links and a client profile, and the grants fail for as long as those settings are out of date. The changes that cause this are a new `sub`, fixed in the links, and a new `platform`, fixed in the profile.